To declare an RBAC Group (role-based access control group) with the Anthropic Terraform provider, a configuration has to supply exactly one value: the group's name, written as a string. Uniqueness of that name is not enforced, which means the name alone is not guaranteed to single out one group. In the `anthropic_beta_rbac_group` resource, this required argument is called `name`.